**Q: Our organization just cleared Anthropic's Cyber Verification Program. Which model does that open up, and will it reason better than what we already have with Claude Fable 5.2?**

Verification gives you access to Claude Mythos 5.2, whose Claude API ID is `claude-mythos-5-2`. The model is offered to organizations verified through Anthropic's verification programs, and the Cyber Verification Program is one example of those programs.

Don't plan on a capability jump, though. Claude Mythos 5.2 has the same capabilities as Claude Fable 5.2 (`claude-fable-5-2`), and the two share the same context window, output limit, thinking behavior and tokenizer. They differ in who can call them: Claude Fable 5.2 is open to all customers on the Claude API, while Claude Mythos 5.2 requires that verification.